Tag breakdowns in the Usage and Cost Analytics API were added on December 16, 2026, in beta for eligible Claude Enterprise organizations. A tag is a label such as a cost code. With this addition, the API could split usage and cost by tag across projects and also across the chats and sessions that sit outside projects.